The `/ip-legal:cease-desist` skill, which drafts and triages cease-and-desist (C&D) letters in the ip-legal plugin of Anthropic's claude-for-legal repository, gives a short reason for telling Claude to surface uncertainty on subjective legal calls. In the skill's words: "Sending a C&D on an assumption is a one-way door; surfacing doubt is a two-way door." On that reasoning, uncertain questions such as infringement are flagged for attorney review instead of being silently treated as fine.